Volunteers for a city tree survey hand in a folder of field reports, and the parks team wants a single checked table of species and locations. One long agent loop fills its context just reading them.

A Claude Managed Agents (beta) multiagent session can run this as a pipeline of three roles:

- An extractor, a fast agent on Claude Haiku 5.5 (`claude-haiku-5-5`) for example, writes one JSON file per input document.
- A verifier agent compares each JSON file with the document it came from.
- The lead applies the corrections and writes the final table to `/mnt/session/outputs/`.

Each delegated piece runs in its own thread with a fresh context window, and only its report returns to the lead. Threads share the container's filesystem but not each other's conversation, so every task has to state its input and output paths. The client still creates one session and reads one stream.